**Marketing variations from one product description request**

Getting several versions of marketing copy, each optimized for a different audience, from a single product description request takes a few steps. A central LLM first judges which kinds of copy would be valuable, then generates task descriptions on the fly for worker LLMs, whose variations come back as one coordinated set. This is the worked example in the orchestrator-workers recipe of the Claude Cookbook, dated December 19, 2024.